**Our backend talks to the Claude API over raw HTTP, no SDK. After an Agent Skill generates a document, which endpoint returns the actual bytes?**

Use the Files API content endpoint. Files that an Agent Skill produces on the Messages API, such as a `.pptx` deck or an `.xlsx` workbook, are written inside the execution container, and the Messages response carries a file ID for each one. Take that ID and request:

```
GET /v1/files/{id}/content
```

If a request produced several files, repeat the call once per ID. Should part of your stack use the SDK later, the equivalent there is `client.files.download(file_id)`, given the same ID from the response.